Copying one line into the old `.env` looked like the whole fix to a developer rolling back a parcel-locker support agent on Docker Compose after `no encryption key is configured` appeared in the log.

More is needed. A self-hosted Claude Managed Agents server with an encryption key can't use unencrypted secrets, and `reseal` encrypts any that remain. After copying the `CMA_STORE__CREDENTIALS_ENCRYPTION_KEY` line and running `docker compose down` in the old directory, run this in the new directory:

```bash
docker compose up --build -d cma-server
docker compose exec cma-server sh -ec '
  case "$(uname -m)" in x86_64) plat=linux_amd64 ;; aarch64) plat=linux_arm64 ;; esac
  exec "/opt/cma-server/bin/$plat/cma-server" reseal -config /etc/cma-server/config.yaml'
```

The `case` line selects the binary: `/opt/cma-server/bin/linux_amd64/cma-server` on x86_64 and `/opt/cma-server/bin/linux_arm64/cma-server` on aarch64. Redeploy the old release afterward.